Capacity planning for a novel-editing assistant raises a sizing question. Most manuscripts stay under 200k tokens, a few fill a 1M-token context window, and the developer wants the text visible in traces.

With Full content, the Claude OpenTelemetry mode that records prompts and responses, the default limit is 0.75 MB of content per span (one step in a trace). That amount fits a 200k-token context window of English text and sits below the 1 MB request limit that many observability platforms and proxies enforce. The typical manuscript needs no change.

A full 1M-token context window takes about 4 MB. To keep those prompts and responses whole, he raises or removes the limit, provided his observability platform accepts larger payloads. If the platform, or a proxy in front of it, rejects large requests instead, the limit should go down.